**Decision guide: when the obvious access route is blocked**

The custom-connector skill in Anthropic's Claude for Manufacturing plugin tells Claude how to reroute when a plant's system cannot be reached at a higher rung of its access ladder. The rungs used below are Tier 4 (a read-only database view), Tier 5 (a Zapier bridge) and Tier 7 (a scheduled export).

**Does a vendor MCP server exist, but outside the customer's plan tier?** Explain what the upgrade would unlock so that the customer can price the trade-off, then move down to the next tier that works.

**Does the license exclude API access?** Choose among Tiers 4, 5 and 7, and say what an API license would buy.

**Is the system on-prem, behind a firewall, with no external reachability?** Go to Tier 7. Claude should not build a design around a VPN that the customer has not agreed to.

**Is it homegrown software with genuinely no documentation?** Use Tier 4 or Tier 7, and expect the customer's own developer to be the only reliable source of truth.

**Is customer IT refusing all access?** The skill describes this as common, and asks for a named escalation path instead of a stalled build. An export request at Tier 7 usually resolves it, because IT departments are far more willing to schedule a report than to issue credentials.

**Are the API's rate limits too low for the data volume?** Split the work. Bulk data moves to a Tier 7 export, events stay on the API, and the two tiers run side by side.